PHPStan and PHP CS Fixer are the two code quality tools used in anthropics/anthropic-sdk-php, the repository of the Anthropic SDK for PHP. PHPStan handles static analysis, and PHP CS Fixer handles formatting. The repository provides one script for linting and another for formatting.

To lint:

```sh
$ ./scripts/lint
```

To format:

```sh
$ ./scripts/format
```